# Worked Example: Finishing a Claude LTI Setup

Priya administers both Canvas and Claude for Education at her university. She is setting up the Claude LTI, the LTI 1.3 integration that connects the two. Setup runs in three stages: create a developer key in Canvas, install the LTI as a Canvas app, then turn on the integration in Claude for Education organization settings. Her developer key is already saved and switched on, so she starts at stage two.

**Installing the app.** In Canvas she opens Admin -> Settings -> Apps, clicks "View App Configurations," and selects "+ App." For Configuration Type she chooses "By Client ID" and pastes the Client ID that Canvas generated for her Claude LTI developer key. She clicks "Install" and refreshes the course page.

**Collecting the Deployment ID.** Before leaving Canvas, Priya goes to Admin -> Settings -> Apps -> View App Configurations, clicks the Claude LTI Settings button, and opens Deployment ID to copy the value.

**Enabling the connector.** She signs in to Claude for Education as an administrator and visits Organization settings > Connectors (https://claude.ai/admin-settings/connectors). She finds Canvas and clicks "Enable," which opens a settings modal. It asks for three things, and she has each ready:

- Canvas Domain: her university's Canvas domain
- Client ID: the same one she used for the app install
- Deployment ID: the value she just copied

Priya clicks "Save Changes," and the Canvas integration shows as enabled.